An automation engineer has a job that runs `claude -p --no-session-persistence`, which has saving turned off. From inside that run she starts an interactive Claude Code session to investigate a failure, and the new session shows:

```text
Transcript saving is off — inherited CLAUDE_CODE_CHILD_SESSION marker · restart with CLAUDE_CODE_FORCE_SESSION_PERSISTENCE=1 to keep future transcripts
```

This notice can appear when an interactive session starts inside another session that isn't saving. The inner session keeps working, but Claude Code isn't saving its transcript, the record of the conversation.

She has one step for the present and one for next time. Entering `/export` in the session keeps a copy of the current conversation. To have the next session saved, she exits and starts `claude` from her shell with the variable set:

```bash
CLAUDE_CODE_FORCE_SESSION_PERSISTENCE=1 claude
```